Workspace geo, set per workspace in the Claude Console, determines two locations on Claude Platform: where data is stored at rest and where endpoint processing occurs. Endpoint processing includes tasks such as code execution and image transcoding. The setting belongs to the workspace rather than to a request, and it is separate from inference geo, the data residency control that decides where model inference runs.